**Which model do the helpers use?**

Ingrid wrote a Claude Code skill for drafting release notes and gave it a `model` setting of its own. She wants that choice confined to the skill, with helper agents and conversation summaries staying on the model she picked for the session.

Claude Code 2.1.330 (November 20, 2026) made that the behavior. Skills that Claude runs with a `model` setting leave subagents, forks, compaction and `/recap` on the session's model. The exception is `context: fork` skills, which the change did not cover.

The same release made a subagent's model fallback carry over. Once a subagent has fallen back to another model, the agents with no model set and the forks it then starts run on the fallback. The agents those start use its Bedrock region, which matters if Ingrid's team works on Amazon Bedrock.